**How many Contact Center operations cover inboxes, hours and flows?**

Eighteen operations of the Zoom Contact Center API deal with inboxes, 14 with operating hours and 11 with flows. Smaller groups cover logs (5), notes (4) and messaging (1). Each group is a tag, the heading under which related endpoints are filed, and all of their paths are appended to `https://api.zoom.us/v2`. These counts come from the reference file `skills/rest-api/references/contact-center.md`, shipped with the Zoom plugin for Claude in the `partner-built/zoom-plugin` directory of the GitHub repository anthropics/knowledge-work-plugins.